`anthropic.types.beta` holds the Python SDK types for an extended output batch, a beta of the Message Batches API allowing up to 300,000 output tokens. `Request` comes from `anthropic.types.beta.messages.batch_create_params` and wraps `MessageCreateParamsNonStreaming` from `anthropic.types.beta.message_create_params`. The batch is created through the beta namespace, with the header listed in `betas`. This example targets Claude Opus 5.5.

```python
from anthropic.types.beta.message_create_params import MessageCreateParamsNonStreaming
from anthropic.types.beta.messages.batch_create_params import Request

client = anthropic.Anthropic()

batch = client.beta.messages.batches.create(
    betas=["output-300k-2026-03-24"],
    requests=[
        Request(
            custom_id="novel-draft",
            params=MessageCreateParamsNonStreaming(
                model="claude-opus-5-5",
                max_tokens=300_000,
                messages=[{"role": "user", "content": "Draft a full-length novel about a lighthouse keeper."}],
            ),
        ),
    ],
)
```